Claude Home Screen widgets were in beta when Anthropic announced them on December 14, 2026, and Anthropic attached three caveats. Claude may not get a widget right on the first try. Widgets could not be shared yet. And most health and finance connectors were not supported. A user who wants something changed in a widget can ask Claude to change it.